**Is there a tool that finds where my code breaks Claude's thinking blocks?**

Yes. The `claude-api` skill, an open-source Agent Skill that ships with Claude Code, has a subcommand for this job. Start Claude Code in the repository that assembles your Claude API requests, then enter:

```text
/claude-api preserved-thinking-migration
```

The subcommand targets preserved thinking, under which a `thinking` block holds only while the `system` prompt, `tools`, and earlier messages are unchanged. It locates the spots where your code alters that history and then fixes them. Pick the repository with care: it should be the one containing the request-building code, because that is the code being checked and changed.